During an on-call handover, Tomás is given the ID of one rule in his Anthropic organization's federation setup and asked to check it, then change it. His first instinct is to write a PUT request in Go.

Two methods in the Anthropic Go SDK cover the job, and neither uses PUT. `client.Organization.Federation.Rules.Get` reads a federation rule with GET /v1/organizations/federation_rules/{federation_rule_id}. `client.Organization.Federation.Rules.Update` changes it with POST on that same path, and it takes a body of type `anthropic.OrganizationFederationRuleUpdateParams`. Both take the rule's ID as a string after the context, and both return `*anthropic.FederationRule`, so one variable can hold either result.

```go
rule, err := client.Organization.Federation.Rules.Get(ctx, federationRuleID)
if err != nil {
	return err
}
// inspect rule, then prepare body (anthropic.OrganizationFederationRuleUpdateParams)
rule, err = client.Organization.Federation.Rules.Update(ctx, federationRuleID, body)
```